Partner-operated cloud platforms are the ones on which the cloud provider, not Anthropic, invoices you for Claude usage. Two platforms fall into this group: Claude Models on Google Cloud (Google managed) and Amazon Bedrock. Each provider publishes its own official Claude prices, at https://cloud.google.com/vertex-ai/generative-ai/pricing#claude-models and https://aws.amazon.com/bedrock/pricing/ respectively. The contrasting group is the Anthropic-operated cloud platforms, which are billed through a marketplace and include Claude Platform on AWS and Claude in Microsoft Foundry.